**Q: The IDs in TRES Finance ledger links look like uppercase constants, so I'd write `platforms=ETHEREUM`. Is everything uppercase?**

Platforms are the exception you have run into. The tres-ledger-link skill, part of the TRES Finance plugin for Claude Code, requires `platforms` values in lowercase: `ethereum`, not `ETHEREUM`. Other enum IDs, meaning the fixed identifiers that the schema defines, match the schema's spelling. An activity is `SPAM`, not `Spam`, and an asset class is `CRYPTO`, not `crypto`. The skill also forbids using display names where the dashboard expects enum IDs. It warns that a wrong value silently produces a broken or empty view.

```
?platforms=ethereum&assetClasses=CRYPTO
```